`user` and `managed` are the only two organization roles that the API can assign in a Claude Enterprise (claude.ai) organization. Enterprise has its own role set, distinct from the one in Claude Console organizations, where the roles are `user`, `claude_code_user`, `developer`, `billing` and `admin`. The Console role table therefore doesn't describe what a member of an Enterprise organization can be given through the Admin API.